By the pass-rate approximation `1/sqrt(n·R)`, 100 cases run twice and 50 cases run four times give the same estimate, roughly ±7 points, because the formula uses only the product of cases (n) and repetitions (R). A developer planning an eval for a Claude API application therefore settles how many cases to write and how often to repeat them together, at the time the set is sized. What both choices control is the eval's noise floor.